**Q: Writing a parser for MCP Events responses. Do they use a special result envelope, or different `resultType` values per method?**

Neither. SEP-3415 (created 2026-10-05) sets one convention for the whole Model Context Protocol Events extension, which is defined for protocol revision `2026-07-28` and later: each result the extension defines is a standard `Result`, and each carries the same marker:

```jsonc
"resultType": "complete"
```

Your parser can therefore handle these results as ordinary MCP `Result` objects and expect the value `"complete"` whichever Events method produced them. SEP-3415 reflects the design as accepted, and the current specification is authoritative for later changes.